"Allow for all scheduled runs" is the choice that lets one Claude Cowork scheduled task use a connector tool without asking when that tool is set to "Always ask," the permission that has Claude request approval before each use. Otherwise the task may wait for your answer or finish without the tool. On the web or in Claude Desktop, click "Scheduled" in the left sidebar, open the task and edit it. Set the approval mode to Manual, then choose "Allow for all scheduled runs" when Claude asks.